**No account team, no word from Anthropic about user profiles. Who do I ask?**

We're a small shop building on the Claude API. In one feature, Claude runs behind the scenes and customers have no way to steer it.

**Answer:** When Anthropic hasn't told you that your platform needs user profiles, or you're unsure about part of your product, the account team is the place to ask. Without one, ask Anthropic support. Your background feature deserves extra care. End users are the people outside your company who use your product or service, and if they cannot direct or prompt the model, the guidance is to ask your account team before you create any user profiles. Raise that question first rather than creating profiles in advance.